Tomás reconciles AI costs for his IT department. He added up the spend shown against every skill for one day, compared it with the organization's spend report, and found the skills total lower.

That gap is expected with `estimated_overage_spend`, a field of the Claude API's Get Skill Usage endpoint (`GET /v1/organizations/analytics/skills`, beta, Claude Enterprise plan, `read:analytics` scope). The field takes each member's daily post-discount, pre-credit metered overage spend and allocates it across the skills that the member used. It shares its cost basis with the organization's spend reporting and the Cost & Usage API, so per-skill figures are directly comparable with those.

Spend with no skill attribution is not represented, and that includes any day on which a member invoked no skill. Skill rows therefore sum to at most those totals. Tomás can compare the two sets of numbers, but he should not expect them to match.